**Letting the gateway supply the model picker**

An administrator who wants the Claude Desktop model picker to follow whatever a self-hosted LLM gateway offers doesn't have to write a model list. With Claude Desktop on third-party (3P), the app asks the gateway for its models and keeps the ones whose IDs it can recognize as Claude, leaving any others out of the picker. This discovery happens when `inferenceModels` is left unset, and the list comes from the gateway's answer to `GET /v1/models`.